Coding tasks that had taken days were done in hours, and AI wrote the majority of the code. That result applied to the top-performing technical teams at one Claude customer, according to an Anthropic case study. Extending AI-driven development to the vast majority of all coding work was the company's target at the time. The customer was Quantium, a data analytics and AI consulting company.